**With translation on, where does the untranslated text show up in the Zoom plugin's Windows transcription example, and what do I learn when something fails?**

The `TranscriptionManager` class in this Zoom Video SDK example, from the partner-built Zoom plugin in Anthropic's knowledge-work-plugins repository, has a method for each case. `OnOriginalLanguageReceived` handles the original-language message, before translation. It takes an `ILiveTranscriptionMessageInfo*` and prints the result of `getMessageContent()` with an `[Original]` prefix.

`OnError` receives two `ILiveTranscriptionLanguage*` arguments, the spoken language and the transcript language:

```cpp
void OnError(ILiveTranscriptionLanguage* spoken, 
             ILiveTranscriptionLanguage* transcript);
```

It logs "Transcription error", then the name of each non-null language, read with `getLTTLanguageName()`.